`CLAUDE.md` in Claude Code is an instruction file that you write and Claude reads, and it should hold only what isn't in the repo. A description of the project's architecture or file layout does not need to be there, because Claude reads the repository itself. Including such a description was once good advice, and it is now safe to drop.